**Turning on chat, share and other features in Zoom's pre-built UI**

Switching on a feature in the Zoom Video SDK UI Toolkit means setting its key to `{ enable: true }`, as the Zoom plugin for Claude's React example does for `video`, `audio`, `share`, `chat`, `users` and `settings`:

```typescript
chat: { enable: true },
share: { enable: true },
```

Those keys live in an object called `featuresOptions`. It is one of four properties in the example's session config, next to `userName`, `sessionName` and `videoSDKJWT`, the last of which carries the JWT signature fetched from the backend.